The `description` of a memory store in Claude Managed Agents is passed to the agent so that it knows what the store contains. A memory store (public beta) is a collection of text documents that lasts across sessions. Since the model is the reader, the text should be written for the model and not for people. A Python example:

```python
store = client.beta.memory_stores.create(
    name="User Preferences",
    description="Per-user preferences and project context.",
)
```